**My hook can't use the app's Google login**

*I signed in with Google inside Claude Desktop, so I expected my hook script to pick up `GOOGLE_APPLICATION_CREDENTIALS`. The app doesn't seem to set it. Bug?*

That's the intended behavior. In Claude Desktop on 3P with Google Cloud's Agent Platform (formerly Vertex AI), in-app Google sign-in doesn't write a credentials file, and the app doesn't set `GOOGLE_APPLICATION_CREDENTIALS`. The sign-in isn't what your script authenticates with. Hooks and MCP servers running on the device, along with commands in Code sessions, use the user's own `gcloud` credentials if the user has any. A hook that calls Google Cloud therefore acts under whatever `gcloud` credentials exist for that user, regardless of the account signed in to the app.